**Making requested regions line up with your file**

Sofia digitizes dense technical documents. She wants Claude to ask for close-ups, and she needs the rectangle it names to match the same rectangle in the image her code holds, without guessing at a scale factor.

The zoom-tool pattern in the Claude Cookbook settles the coordinate space in three steps. First, pre-resize the image you send with `resized_size()`, the reference implementation from Anthropic's public docs, so that Claude's pixel coordinates map 1:1 onto the image you have. Second, state the dimensions and the top-left origin in the prompt. Third, define the zoom tool to take absolute pixel coordinates: `x1`, `y1`, `x2`, `y2`.

The recipe's Python version labels the resized copy, `view`, with its index `i` as `f"Image {i} ({view.width}x{view.height} pixels):"` and includes this sentence in the prompt:

```text
Coordinates are absolute pixels with the origin at the top-left corner.
```